**Two different ceilings of 64**

Sixty-four turns up twice when working with Claude project tags through the beta Admin API, and the two cases measure different things. One is about the payload of a tag-setting request: assignments plus removals may cover no more than 64 tag keys. The other is about the organization as a whole, which may have up to 64 tag keys in the active state. These are the per-request limit and the active tag key limit.